An engineer maintaining a support chatbot wants to pull a file's contents from a separate server process and paste them into the message she sends to Claude. She is unsure what actually travels between her client and that server.

With MCP (Model Context Protocol), this is a resource read. A resource is data an MCP server exposes for inclusion in prompts. The exchange has two messages:

1. The MCP client sends a `ReadResourceRequest` to the MCP server.
2. The MCP server responds with a `ReadResourceResult`, which contains the resource data.

Once the result arrives, her application code can put that data directly into the prompt. The model plays no part in requesting it: her code triggers the read through the MCP client, receives the content, and builds the prompt around it before Claude sees anything.